**Q: Does anything actually execute when only the servers of self-hosted Claude Managed Agents are running on a freshly restored database? No sandboxes, no workers.**

Yes, it can. Turns that were unfinished can restart as soon as the servers come up, and their model calls and MCP calls come with them. That happens before you've had time to pause agents again, so an agent could use a vault credential during those minutes.

If a credential must not be used even briefly, revoke it at the service that issued it. Do this before you restore the backup, so the credential is already dead when the servers start.